**How the two option builders differ**

`build_options()`, the guided demo's Python function in `01-guided-demo/agent.py` of Anthropic's agent-sdk-workshop repository, checks three booleans and sets SDK options directly. `_build_options()`, its counterpart for the breakouts in `02-breakouts/_shared/agent_base.py`, takes different input. It reads the lists that you wrote and translates them into SDK options. The input differs, but the two functions build the same `ClaudeAgentOptions` shape.